To keep Claude Code's self-hosted Agent Proxy on Kubernetes nodes that run nothing else, the example manifest selects a dedicated node pool by label with `nodeSelector` and tolerates that pool's taint with `effect: NoSchedule`. The proxy sits between self-hosted runners and the Anthropic API and holds their Anthropic tokens in memory. The same manifest fixes the exact image with a digest, written as `<your-registry>/agent-proxy@sha256:<digest>`, and sets `replicas: 1`, strategy type `Recreate`, and `terminationGracePeriodSeconds: 30`. These settings belong to the Deployment saved as `agent-proxy-deployment.yaml`, which lives in the `agent-proxy` namespace.